**Q: Reviewing a pull request that only changes the model from Claude Opus 5 to Claude Opus 5.5. The author says the feature set is the same, so nothing else needs touching. Approve?**

Hold off until four breaking changes are checked.

1. Thinking can't be disabled on Claude Opus 5.5. Effort is the only control, and it defaults to `medium`. Look for `thinking: {type: "disabled"}` in the code.
2. Forced `tool_choice` (the `any` and `tool` forms, which compel a tool call) returns a 400.
3. Thinking blocks are tied to the model and to the conversation that produced them.
4. Computer use needs the `computer_toolset_20260801` toolset.

The author is right that context, output limit, tokenizer and feature set match Opus 5, but any of these four can still break existing requests.